**Q: Pipe17 admin here. Can MCP access be shut off for an organization?**

A: It can. The Claude marketplace listing for the Pipe17 connector states that admins can turn off MCP access for an organization in Pipe17. MCP stands for Model Context Protocol. The setting is described per organization, which is relevant because a user signs in to the connector with a Pipe17 account that reaches every organization they belong to. The control lives in Pipe17 itself, the order management system behind the connector, and it belongs to admins. Separately, Claude acts as the signed-in Pipe17 user and sees only what that user can see.